**A script stops to ask a question nobody will answer**

An install script requested by Claude pauses for typed input, and nothing ever comes. The application implementing the Claude API bash tool is still reading from its persistent shell, looking for the sentinel line, the unique marker echoed once a command ends. That marker cannot appear, so the session is stuck with no end in sight. The fix is a command timeout: set a deadline on each command, and once it expires, terminate the shell and all the processes that the command launched before bringing up a fresh session.